**Retiring the wiki page of copy-paste commands**

The team behind a community-theater booking site keeps a wiki page of commands for small chores on its self-hosted Claude Managed Agents server, such as looking over skills or starting a test session. Volunteers paste them wrong, and half of them have no tools installed.

Those chores fit the console that the server provides, a webpage at the same address as its API. In a browser, with no SDK or CLI, a signed-in person creates agents, runs sessions, and manages environments, credential vaults, memory stores, and skills. What each person sees depends on their role, and administrators are the ones who create environments.

The commands still have a use for automation. The same work can be done from code or with the `ant` CLI by calling the API on the self-hosted server.